Practice-setting branching is the rule in the ip-legal cold-start-interview skill (Anthropic's claude-for-legal repository) that decides the form of the approval matrix in the user's practice profile. Claude is told to follow the practice setting given in Part 0 of the interview. For a solo or small firm, the matrix is consult-based; for an in-house, midsize or large practice, it is an approver chain. The skill adds, "Do not mix."